The mobilogram pane is a plotting extension for Skyline, the MacCoss Lab's protein analysis software, that visualizes ion mobility data alongside mass spectrometry results. A developer in the lab who had been skeptical of agentic coding tools built and shipped it, and credited Claude Code. It is one instance of a wider change reported in Anthropic's article on the lab: Brendan MacLean's developers came to barely write code themselves, largely instructing Claude Code instead.